A product manager would like her team's sandboxed agent to look things up online and assumes the sandbox's network rules would filter those lookups. They would not.

In the NVIDIA OpenShell demo for Claude Managed Agents in anthropics/claude-quickstarts, `policy.yaml` covers the sandbox and nothing beyond it. Tools that run on Anthropic's side never pass through the sandbox, so the policy has no say over them. For that reason the agent file, `agents/openshell-demo.md`, turns `web_fetch` and `web_search` off, leaving the sandbox as the agent's only route to the network.

If her team turns those two tools back on, the agent gains network access that OpenShell's policy does not govern. The same holds for any MCP server they add to the agent: it is another route, outside the policy.